**Setting up a replacement EFS bucket with Terraform**

A replacement bucket for Enterprise Frontier Safeguards (EFS, beta) on Google Cloud is built once the old bucket's Safety Cases, its findings of possible misuse, have closed. The platform then does the following:

1. Adds a second module block and output to `main.tf`, giving them new names.
2. Reruns the Terraform commands.
3. Sets up notifications for the new bucket.
4. Signs in as an admin and saves the new bucket.

The old bucket is kept working until it expires.